**I assumed I'd have to dig up the channel's ID myself before using the Slack plugin's `summarize-channel` command. Is that right?**

No, the channel name is enough. The `summarize-channel` command, part of the partner-built Slack plugin in anthropics/knowledge-work-plugins, makes the lookup its first step. It tells Claude to use the `slack_search_channels` tool to find the channel ID that corresponds to the name you provided. Before that search runs, Claude is told to strip any leading `#` from the argument, so a name typed with a hash sign in front is searched without it. Reading the channel's messages is the next step, after the ID lookup.